**Q: I'm a bit wary of handing my Microsoft password to an AI app. Where does it end up when I connect my personal account to Claude?**

Claude's Microsoft 365 connector doesn't see your password and doesn't store it. A personal Microsoft account such as Outlook.com, Hotmail, Live, or MSN can be connected on Free, Pro, Max, and Ultra plans, and you consent to the requested permissions for your own account. The credentials for that connection are encrypted, and Anthropic's backend infrastructure manages them. The sign-in does give Claude the account's email address, because it requests `openid` and `email`. You can end the access by disconnecting in Customize > Connectors.